**What does my Windows PC need before Claude Science can run code on it directly, outside the virtual machine?**

Claude Science runs code on a Windows PC in a virtual machine by default. Running it directly on Windows instead needs Claude desktop app version 19.28495 or later, and Windows 11 24H2 or later with the November 2026 update. On Team and Enterprise plans, an Owner must also allow it.

Arm PCs have stricter requirements: you need the app's Arm version, 19.39161 or later, and Windows 11 26H1 isn't supported yet.

Weigh the risk before switching. Code running directly can use your GPU and installed software, but your files are less protected than in the virtual machine. Malicious code could reach them, and code can permanently delete files in folders you add.